**Deciding what to share before starting with an AI**

Two decisions come ahead of handing any research to an AI. One is how the scientist and the AI will work together, and the other is which data the scientist is comfortable letting it see, set down as rules. Claude Academy's beta course AI Fluency for Scientists gives this advice in its opening section, titled "Lay the groundwork."